**Q: Got a 400 from the Claude API when activating external storage. What codes can that be?**

Six method-specific codes come with HTTP status 400 on the beta Activate External Storage method, the call that verifies a pending bucket and makes it available. Each one appears as the value of `error.details.error_code` in the response body:

- `grant_required`
- `invalid_storage_arn`
- `organization_not_eligible`
- `provider_not_allowed`
- `storage_verification_failed`
- `user_profile_not_found`

Check that field to learn which of the six you received. The method's two other specific codes use different statuses, 403 and 503, so they won't arrive with a 400. The Claude API's general HTTP errors remain possible on this method as well.